Amara runs a guesthouse and thinks faster than she types. She would prefer to speak her emails and notes at her computer, she sometimes wants help with the wording, and some of her guests speak languages she doesn't know.

A product update from Anthropic, titled "Talk instead of type with Claude in more apps and languages," covers all three needs. The first capability is dictation, meaning speaking text aloud in place of typing it, which works in almost any app on a user's computer. "Almost any" is Anthropic's wording, so it is not a promise about every app. Second, users can have Claude help them write, which suits Amara's replies to guests. Third, Claude can translate conversations out loud, which applies when she and a guest have no language in common.